**Q: My guess is that the Managed Agents MCP server example left claude-cookbooks because it isn't a notebook. Is that the reason?**

Yes. The README left behind in `managed_agents/cma-mcp` explains that the example "is a runnable app rather than a notebook," and that runnable apps belong in anthropics/claude-quickstarts. The anthropics/claude-cookbooks repository keeps the notebook demos.

That division shows in what stays in the cookbook's `managed_agents` folder, which holds notebook tutorials for Claude Managed Agents such as `data_analyst_agent.ipynb` and `slack_data_bot.ipynb`. The MCP server, being an application that you run, now sits in the quickstarts repository under `managed-agents/mcp-server-typescript`.